**Planned drop (Claude API, preserved thinking)**

A planned drop is a deliberate loss of `thinking` blocks, such as after your own code summarizes older turns. It is a documented use of this beta setting (`thinking-binding-controls-2026-08-01`), placed inside `thinking`:

```json
"block_binding": {"prefix_mismatch_behavior": "drop_block"}
```

When code summarizes or cuts older turns, the alternative is to remove the thinking blocks from the turns you keep. Leaving `"drop_block"` on to hide an edit that your code keeps repeating is a different matter and is not a planned drop.